Oskar teaches evening coding classes and is preparing a demo with two panels: one pulls up what has happened in a run, and the other follows activity as a stream.

The beta Bedrock API in the Claude Platform docs supplies one `GET` endpoint for each panel. Activity in a session is recorded as events:

```
GET /anthropic/v1/sessions/{session_id}/events          List Events
GET /anthropic/v1/sessions/{session_id}/events/stream   Stream Events
```

His first panel calls List Events, and his second calls Stream Events, which adds `/stream` to the same path. He swaps `{session_id}` for the session's ID in both. He reminds students that a `POST` to the `/events` path is a different operation, Send Events, and that a built-in tool call's result can be a `user.tool_result` or an `agent.tool_result` event.